Students using Amina's tutoring app keep asking where their past chats went. She wants a list of earlier conversations down the side of the screen, without writing code to decode log files.

"Building a Session Browser", recipe 05 of the Claude Agent SDK cookbook in anthropics/claude-cookbooks, builds that conversation-history sidebar by reading the SDK's on-disk session transcripts instead of writing a parser. It shows paginated session lists with branch, title and last-modified metadata. It replays a stored session's messages without spawning the agent. For organizing history, it renames, tags and filters sessions.

The recipe also covers forking: a session can be branched at any point, and the fork resumed as a live `query()` call. Amina starts with `05_Building_a_session_browser.ipynb` in `claude_agent_sdk` and reads the companion code in `session_browser_demo/`.